**Q: I can't find an app registration for my managed identity anywhere in Entra. How is Anthropic's rule supposed to identify it?**

There isn't one to find. A managed identity has only a service principal in Microsoft Entra ID and no app registration.

For Workload Identity Federation (WIF) to the Claude API, the value you want is the identity's **Object (principal) ID**. This GUID appears as both the `sub` and `oid` claims in the issued token, and the Anthropic federation rule matches on it. System-assigned and user-assigned identities both work. You can read the ID on the Azure resource's **Identity** page. For a user-assigned identity, it is the **Object (principal) ID** on the managed identity resource's **Overview** page.